Most services at Wen's company ship their traces over gRPC, so when she is asked to capture activity from the Claude add-in in Office, she enters the same gRPC address in the Claude.ai admin console. The setting is refused.

Office agents send telemetry to a custom OpenTelemetry collector over OTLP/HTTP only, the HTTP form of the OpenTelemetry protocol. gRPC isn't supported because the add-in runs in an Office WebView. For Claude Enterprise (OAuth) organizations such as Wen's, gRPC is rejected at configuration time.

Wen needs a collector endpoint that accepts HTTP-based OTLP, and she enters its base URL as `otlp_endpoint`. Spans are then sent to this path:

```
{your_url}/v1/traces
```

The add-in appends `/v1/traces` itself, so the base URL is all she supplies. Direct-provider deployments on Amazon Bedrock, Google Vertex AI, or a gateway have the same HTTP-only requirement.